Consider two services that both want the Claude API prompt cache filled at startup with a `max_tokens: 0` call. The first copies its `thinking` and `effort` values into the call, and the API accepts it. The second copies its thinking configuration and receives `invalid_request_error`. Their thinking modes explain the gap. The first uses adaptive thinking. The second uses extended thinking (`thinking.type: "enabled"`, available only on Claude Mythos Preview and on Claude 4.6 and earlier models), which a zero-token request cannot carry.